A game developer wants a saved Claude Code prompt that summarizes recent version-control history. It needs git but no other shell commands, and he is tempted to allow everything to save time.

The setting involved is `allowed-tools`, the YAML frontmatter field that specifies which tools a slash command can use. The command-development skill in Anthropic's plugin-dev plugin lists three patterns for it. `Read, Write, Edit` names specific tools. `Bash(git:*)` allows Bash with git commands only. A lone `*` allows all tools, and the skill says that this is rarely needed.

The second pattern describes his case exactly, and patterns can be combined in one line. One of the skill's examples pairs git-only Bash with named tools:

```yaml
---
allowed-tools: Read, Write, Edit, Bash(git:*)
---
```